**An exception to partial updates in Claude Tag domain entries**

Most updates to a Claude Tag domain entry can leave fields out and keep their stored values. Switching the entry from block to allow, or from allow to block, is the case where that shortcut fails. A body containing only `{"action": {"type": "allow"}}` for a block entry earns a `400` with no error code from the Claude Tag API, a beta available only to Claude Enterprise organizations. The fix is to add `match` to that request with `ports`, `methods`, and `path_patterns` all present.